**The "Pending" badge in the Claude Console**

The "Pending" badge marks users who have been newly invited to a Claude Console organization. It appears with their entries on the Members list, shown on the Members page at platform.claude.com/settings/members. After an organization Admin clicks "Send Invites," each newly added user receives an invite by email and is listed with this badge.